Before sending a multi-step prompt to a current Claude model such as Claude Haiku 4.5, hand it to a coworker who barely knows the task and ask them to follow it. Their confusion predicts Claude's. Explain unclear parts more precisely, and lay out steps as a numbered or bulleted sequence if order or completeness counts. Behind this routine is Anthropic's picture of Claude as a brilliant but new employee who lacks context on your norms and workflows.